# Reader question: "I have a Bedrock API key. Why won't Terraform use it?"

> My shell exports `AWS_BEARER_TOKEN_BEDROCK`. When I run the Anthropic Terraform provider with `platform = "bedrock"`, it stops. Should I paste the key into `api_key` instead?

Neither route works. Claude Managed Agents on Amazon Bedrock doesn't accept an Amazon Bedrock API key, and the provider halts whenever that variable is set. Clear it before you run Terraform:

```sh
unset AWS_BEARER_TOKEN_BEDROCK
```

Moving the key into the block is a dead end, since `api_key` isn't available on this platform. Four other arguments share that status: `auth_token`, `profile`, `organization_id` and `base_url`.

What the provider wants is AWS credentials to sign requests with. It finds them through the default AWS credential provider chain, or you can name an AWS profile:

```hcl
provider "anthropic" {
  platform       = "bedrock"
  aws_region     = "us-east-1"
  aws_account_id = "123456789012"
  aws_profile    = "agents"
}
```

Once the variable is gone, the next thing to verify is the account. The provider goes ahead only if the credentials in the `agents` profile belong to account `123456789012`; otherwise it stops. The `aws_account_id` argument is required, so this check is always present.

Claude Platform on AWS (`platform = "aws"`) gets credentials from the same two places and applies the same required account check. If you later target Claude Models on Google Cloud (Anthropic managed) with `platform = "google_cloud"`, the provider uses Application Default Credentials instead.